**Q: How does the SDK client get a token when I call Claude on Google Cloud from my laptop, and how can I tell that it's working?**

With Claude Models on Google Cloud (Anthropic managed), the SDK client, `AnthropicGoogleCloud` in Python, gets its Google access token from Application Default Credentials (ADC). For local development, sign in with:

```bash
gcloud auth application-default login
```

Then check that ADC works:

```bash
gcloud auth application-default print-access-token
```

ADC is a separate sign-in from the gcloud CLI's own login (`gcloud auth login` or `gcloud init`). Do the ADC sign-in after you set your project in gcloud and your account has been granted `roles/claude.user`.